Filtering the Claude Enterprise Compliance API's remote session list by `user_ids[]` can return sessions in which a task ran, and their `created_at` values need care. A run may reuse an existing session instead of starting a new one, and the timestamp then reflects the session's beginning, not the run. The filter matches because each cloud run happens in a session owned by whoever owns the task, so a user's task yields user-owned sessions. These are the cloud runs of Cowork scheduled tasks.